By default, Claude Tag stays silent in any Slack channel that has a guest in it, a behavior named `Restrict`. Two other values let it answer: `Channel only`, limited to the channel's directly set items, and `Full access`, which allows all the scope's access apart from workspace search while a guest is there. Either value also opens Slack Connect channels (those shared with another company), where Claude Tag answers with limited access. All three values belong to `How should Claude work in channels with guests`, on the Advanced tab of an organization, workspace or channel page.